**Q: So my client mentioned on the phone that she has to respond to something by Friday. I'm logging the call with the clinic plugin from claude-for-legal. Will that date just sit in the call notes, or does anything else happen?**

The `/client-comms-log` skill in Anthropic's legal-clinic plugin tells Claude to watch for this. When a logged communication establishes a deadline, Claude is to offer `/deadlines --add`, the add option of the plugin's deadlines command. The skill's own example is nearly your case: "client said they need to respond by Friday". With the plugin prefix, the command is written:

```
/legal-clinic:deadlines --add
```

The instruction is to offer the step, so whether the deadline gets added there is left to you. The call itself is still recorded as an entry in the case's communications log.